Freelance developer Kwame has always used Claude Code with an API key. He tries to hand a long task to the cloud from his terminal, and the command stops with `Unable to get organization UUID`.

Both `claude --cloud`, which starts a cloud session from the terminal, and `claude --teleport` require signing in with a claude.ai account. An API key, a Console sign-in, or stale stored account details produce that error or a similar one, such as a message beginning `Cloud sessions need a claude.ai sign-in`. Kwame signs in from his shell with his claude.ai account:

```bash
claude auth login
```

Then he retries the original command. Inside a running session, `/login` does the same job. An error that names a third-party provider is a separate problem.